Privilege posture B, "Mixed or not yet screened", is an option at the privilege gate of the `/chronology` skill in Anthropic's claude-for-legal repository (litigation-legal plugin). Under it, Claude is told to extract events and tag every entry with a `priv` flag. The value `ok` marks clearly non-privileged material, `flag` marks potentially privileged material (attorney-client, work product or common interest), and `review` marks entries whose origin is unclear. Flagged entries are visually marked in the output, and the Statement-of-Facts variant filters them out by default.